# Forum thread: "My session goes idle, but the deploy result never prints"

**Question.** I use the Anthropic Python SDK with async tools in Claude Managed Agents (beta, header `managed-agents-2026-04-01`). My custom `deploy` tool runs in the background. The loop has `case "session.status_idle": break`, and my script stops reading before the agent reports the outcome. Doesn't idle mean done?

**Accepted answer.** Not always. An idle event has a stop reason, and one value, `requires_action`, says that a call is waiting on your client. The turn is still in progress then, so you should keep reading. Check the reason before you break:

```python
with client.beta.sessions.events.stream(session_id) as stream:
    client.beta.sessions.events.send(
        session_id,
        events=[{
            "type": "user.message",
            "content": [{"type": "text", "text": "Deploy main to staging."}],
        }],
    )
    for event in stream:
        match event.type:
            # your agent.custom_tool_use case goes here
            case "agent.message":
                for block in event.content:
                    if block.type == "text":
                        print(block.text)
            case "session.status_idle":
                if event.stop_reason.type != "requires_action":
                    print(f"Session idle: {event.stop_reason.type}")
                    break
            case "session.status_terminated":
                break
```

There are two ways out of this loop: termination, or idleness for some reason other than `requires_action`. If the output ends with `Session idle: end_turn`, the turn ran to completion.

Note the order as well. The stream is opened ahead of the first `user.message`, and the agent's words are read from `block.text` in the `"text"` blocks of `agent.message` events.

**Follow-up.** Which ID goes into `stream` and `send`? I have two.

**Reply.** Use the session's, the one starting with `sesn_`. It is the first positional argument to both calls, and `send` also needs the `events=[...]` list.

**Comment from another member.** One caveat on that exit test: it was written for one tool call, no budget, and no other call that waits on the client. Don't assume it holds outside those conditions.